`AnthropicInvalidDataException` is what `create()` and `createStreaming()` throw in the Anthropic Java SDK when a Messages request uses a `JsonValue` to give certain parameters an undocumented or unsupported value. The affected parameters are `model`, `maxTokens` and `thinking` when its value is non-null. The SDK reads those three before sending anything to the Claude API, so the `JsonValue` override available for other body parameters doesn't work on them.